On Claude Enterprise, attaching a customer-managed encryption key (CMEK) can turn on Access Transparency, the log of Anthropic personnel viewing covered content, across the whole organization. One kind of organization is evaluated ahead of that rule and ahead of the Claude Platform rule. For it, activation proceeds workspace by workspace, and the key never enables the feature for the organization as a whole. This is the organization that carries its customers' traffic while offering them Enterprise Frontier Safeguards.